Denying a command by its text is not reliable network control in Claude Code. A deny rule written as `Bash(curl *)` catches `curl` in the form Claude writes it, yet a wrapped call such as `sh -c 'curl …'` is not matched. An admin using server-managed settings on Claude for Teams or Claude for Enterprise who needs enforcement regardless of how the command is worded should add a sandbox block that uses `allowManagedDomainsOnly`.